A research assistant compares agent runs and keeps a spreadsheet column, filled in by hand, for how hard Claude was set to work in each run. The notes are often missing or out of date.

With the Python Agent SDK (`claude-agent-sdk`), a hook can record this itself. A hook is a callback that runs on an event such as a tool call, and its input includes the fields of `BaseHookInput`. One of them, `effort`, has the type `HookEffort` and gives the effort level at the time the hook runs, for example `{"level": "high"}`. The field is optional, so the code must allow for its absence:

```python
def effort_level(hook_input):
    effort = hook_input.get("effort")
    return effort.get("level") if effort else None
```

The callback passes its input to this helper and writes the result to the spreadsheet row.